Coming from payment systems, a developer at a fitness studio chain expects to attach a unique token to each upload of the class-planning plugin so that duplicates are ignored. She also assumes she can remove any stray copy afterwards.

Neither assumption holds for the Plugins API on Claude Platform. No endpoint accepts an `Idempotency-Key`, so repeating Create a plugin or Create a version can store the same files twice, and a single version cannot be deleted.

The safeguard is on her side. Before sending a failed upload again, she uses the response to tell whether it was stored, and after a `5xx` or a lost response she checks what the first attempt left behind. Those checks are reads, so the API key needs a read scope as well as `write:plugins`. A key with only the write scope does not cover them.